**Annotated listing: the open, send, read, close cycle of a Claude Managed Agents session in PHP**

This listing is the skeleton of a single exchange with an existing Managed Agents session, using the beta namespace of the PHP SDK. The numbered comments are explained underneath.

```php
$streamingClient = new GuzzleHttp\Client(['stream' => true]);

// (1)
$stream = $client->beta->sessions->events->streamStream(
    $session->id,
    requestOptions: ['transporter' => $streamingClient],
);
// (2)
$client->beta->sessions->events->send(
    $session->id,
    events: [
        [
            'type' => 'user.message',
            'content' => [['type' => 'text', 'text' => 'Summarize the repo README']],
        ],
    ],
);
// (3)
foreach ($stream as $event) {
    echo $event->type, "\n";
    // (4)
    if ($event->type === 'session.status_idle' && $event->stopReason->type !== 'requires_action') {
        break;
    }
    if ($event->type === 'session.status_terminated') {
        break;
    }
}
// (5)
$stream->close();
```

1. `streamStream()` opens the live server-sent event (SSE) feed for the session ID passed first. Without the streaming transporter in `requestOptions`, execution never gets past this statement.
2. The task travels as a `user.message` event whose `content` lists blocks. The reply text comes later, on the stream, in `agent.message` events.
3. The returned object goes straight into `foreach`. The string in `$event->type` identifies each event.
4. Two status events can end the loop. Termination ends it unconditionally. An idle event ends it only when the stop reason is something other than `requires_action`, since that value means the session is waiting on the client and streaming has to go on.
5. After the loop breaks, `close()` releases the stream.

The skeleton omits approval handling. A session whose tool calls can pause also needs code inside the loop that answers each paused call, or the loop will keep streaming while the session waits.